Non-technical people suddenly shipping user interface (UI) changes and other product improvements, alongside engineers shipping much more, was the shift one startup founder reported. He counted himself among the non-technical people. The account came from Parahelp co-founder Mads Lunau Liechti, and "The Claude Code guide for startups," dated August 20, 2026, used it to illustrate how agentic coding lowers the barrier to building products.